A developer's travel-planning agent has two annoyances. Long conversations keep growing over many rounds of lookups, and each lookup begins only after the model's whole reply has arrived.

The tools support in the Anthropic TypeScript SDK gained an addition for each in September 2026. Version 0.127.0 (2026-09-18) added `compactBeforeNextTurn()` to the tool runner, a method whose name states when the compaction happens: ahead of the next turn. Version 0.129.0 (2026-09-28) added the option to start tool calls while the reply streams, so that a call does not have to wait for the end of the reply.

Starting early was introduced as optional. An upgrade to 0.127.0 brings only `compactBeforeNextTurn()`, while 0.129.0 or later contains both the method and the early-start option.